Dmitri, a legal technologist supporting an in-house team, is asked where the AI policy checker gets its picture of the company. He needs to know which file to open and what should be in it.

The policy-monitor skill of the ai-governance-legal plugin, in Anthropic's claude-for-legal repository, loads its state from one configuration file:

```
~/.claude/plugins/config/claude-for-legal/ai-governance-legal/CLAUDE.md
```

It reads three sections there. `## AI policy commitments` holds the commitments extracted from the published policy. `## Use case registry` lists approved, conditional and never use cases. `## Outputs` records the outputs folder path, the location of the AI policy document and the last sweep date. If Dmitri wants to confirm which folder a sweep will scan, `## Outputs` is the section to check, and questions about a use case's status lead to `## Use case registry`.